# The Web Tools in the Python Agent SDK: WebSearch and WebFetch

The Claude Agent SDK for Python exposes two built-in tools for reaching the web. `WebSearch` starts from a query, and `WebFetch` starts from a URL. Each has a defined input dict and output dict.

## WebSearch

The only required input is `query`, the search string. Two optional lists of strings narrow the results. `allowed_domains` keeps only results from the listed domains, and `blocked_domains` ensures that results from the listed domains never appear.

```python
{
    "query": "asyncio task groups",
    "allowed_domains": ["docs.python.org"],
}
```

The output has three keys: `query`, `results`, and `durationSeconds`, a float giving how long the search took in seconds. The `results` list is mixed. An item is either a plain string or a dict holding a `tool_use_id` and a `content` list, where each entry has a `title` and a `url`.

## WebFetch

`WebFetch` needs a `url` to retrieve and a `prompt` to run on the retrieved content. An optional integer, `offset`, gives the number of characters to skip from the start of the page. That input requires Python Agent SDK 0.2.164 or later.

```python
{
    "url": "https://example.com/guide",
    "prompt": "List the configuration options described here",
    "offset": 5000,
}
```

Six keys come back:

| Key | Meaning |
| :- | :- |
| `bytes` | Size of the fetched content, in bytes |
| `code` | HTTP response code |
| `codeText` | Text of the HTTP response code |
| `result` | The answer to the prompt, or the page text |
| `durationMs` | Milliseconds spent fetching and processing |
| `url` | The URL that was fetched |

Note that `offset` counts characters while `bytes` counts bytes, so the two numbers use different units.